**Froze the opening message, appended file updates, and old thinking still fails**

*Claude API. Our previous code rewrote turn one whenever `CLAUDE.md` changed. Now we append `tool_use` / `tool_result` pairs. What did I miss?*

Keeping the opening message and `system` as last sent preserves only the thinking produced since they last changed. Blocks from before those rewrites were produced after different text, so they fail the preserved-thinking check that earlier history is unchanged.

For conversations where either one changed earlier, also set `thinking.block_binding.prefix_mismatch_behavior` to `"drop_block"` (beta `thinking-binding-controls-2026-08-01`), which drops failing blocks so requests succeed. It needs `adaptive` thinking. The other route is to move the file's text and delete all earlier `thinking` and `redacted_thinking` blocks once, between tool rounds, as a recorded strip.